**Similar platform names, different tool support**

Two Amazon Bedrock entries and two Google Cloud entries differ in how a developer's own tools can be used with Claude. On Amazon Bedrock (bedrock-runtime) and Claude Models on Google Cloud (Google managed), as on Microsoft Foundry, only the Messages API is listed. Amazon Bedrock and Claude Models on Google Cloud (Anthropic managed) add Managed Agents, as do the Claude API and Claude Platform on AWS. The choice of model makes no difference, because all Claude models support the feature, called custom tools.